A developer porting a weather-briefing generator to Claude carries over a habit from an older project: supplying his own socket factory and certificate checks to every HTTP client. He looks for the matching hooks in the Anthropic Java SDK.

They exist on `AnthropicOkHttpClient.builder()`, which configures HTTPS/SSL through three methods. Each argument below stands for an implementation the application provides:

```java
import com.anthropic.client.AnthropicClient;
import com.anthropic.client.okhttp.AnthropicOkHttpClient;

AnthropicClient client = AnthropicOkHttpClient.builder()
    .fromEnv()
    .sslSocketFactory(yourSSLSocketFactory)
    .trustManager(yourTrustManager)
    .hostnameVerifier(yourHostnameVerifier)
    .build();
```

Most applications should not call `sslSocketFactory`, `trustManager` or `hostnameVerifier`, and should rely on the system defaults instead. Those defaults include special optimizations that can be lost when the implementations are modified. Since habit is this developer's only reason, the better fit is to drop the three lines and build the client with `AnthropicOkHttpClient.builder().fromEnv().build()`.